Capping searches at five per turn on the Claude Messages API is done with `{"type": "web_search_20250305", "name": "web_search", "max_uses": 5}`. If a sixth direct search is attempted in that turn, its result block holds an error object in place of results:

```json
{"type": "web_search_tool_result", "tool_use_id": "srvtoolu_a93jad", "content": {"type": "web_search_tool_result_error", "error_code": "max_uses_exceeded"}}
```

Searches launched from code execution behave differently, because going over the limit there ends the code execution run with an error. For direct calls, the code to watch for is `max_uses_exceeded`.